Working with a `.java` file is what triggers the Eclipse JDT Language Server in Claude Code, and the activation is automatic. From then on, Claude Code relies on the server for three things in Java projects: intelligent code suggestions, error diagnostics, and refactoring operations. This behavior applies once the Claude marketplace plugin Java LSP (Eclipse JDT.LS) is installed.